Who can connect an AWS KMS key to Claude depends on the product: Claude Enterprise requires an Owner or Primary Owner, while Claude Platform requires an Organization Admin. Holding the right role isn't enough by itself. The organization also needs Anthropic's approval for Access Transparency, an enabled Compliance API, and the key feature itself switched on. Together, these conditions are among the Claude-side prerequisites for customer-managed encryption keys (CMEK) with AWS KMS.